Downstream skills need to know when the data processing agreement (DPA) template or the reference privacy impact assessment was skipped during setup, and the note `[POSITIONS UNTESTED]` in the practice profile tells them. It belongs to a wider rule against silent gaps: a `[PLACEHOLDER]` should stand for something the user chose to skip, not a question that scrolled past. For that reason, open items, above all the three seed documents and DPA positions, are listed and offered for completion before the profile is written. The privacy-legal cold-start-interview skill in the anthropics/claude-for-legal repository gives Claude these instructions.